Delegation to subagents, one approach to multiagent work in Claude Managed Agents (beta), has the session's agent assign tasks to other agents itself. Every subagent runs in its own session thread, which you can list and stream. Use it if the agent should follow up with a subagent after a report arrives, or if it needs specialists that you list, each with its own system prompt and tools. The structure is flat, since delegation extends only one level deep.